`idp_hint=claude` reaches your connector's authorization endpoint in the URL that Claude sends the browser to, after a person adding the connector picks **Continue with Claude**. Signing in with Claude is a Beta Service, so parameters can change. The request looks like this:

```text
https://auth.example.com/authorize?response_type=code&client_id=CLAUDE_CLIENT_ID&...&idp_hint=claude
```

Read the `client_id` with care. `CLAUDE_CLIENT_ID` is a placeholder for the ID that your server uses for Claude. It is not the client ID of your OAuth app in the Claude Console.